**`copyTranscriptForFork()` and `copySubagentsForFork()`**

`copyTranscriptForFork()` and `copySubagentsForFork()` are alpha functions in the TypeScript Agent SDK, and both require v0.3.354 or later. They support forks, which are copies of a session that let a conversation go in another direction. `copyTranscriptForFork()` copies a session's transcript into a writable stream that your application passes in; use it in place of `forkSession()` when each message should keep its UUID. `copySubagentsForFork()` copies subagent transcripts from a session to its fork.